**Checking a platform before having Claude run Python**

A team on Microsoft Foundry that wants Claude to write and run Python should check whether its deployment is hosted on Anthropic. A team on Google Cloud should check whether it uses the Claude models that Anthropic manages. Those two setups, together with Claude Platform on AWS and the Claude API, are the ones where, as of October 2026, the Messages API's code execution tool runs. That tool gives Claude a container for its code.